With the season ending, a garden center manager asks her back-office assistant for a discount on planters that is deeper than the store's rules permit. She would be annoyed to find a smaller discount queued up without being asked.

The pricing-promotions skill for the merchant agent in Anthropic's anthropics/commerce-agents repository covers a request past a cap, such as `max_promotion_discount_pct`, which bounds a promotion's depth. It tells Claude to name the cap and propose a figure inside it, either in the text or as a chip, and to stage that figure (hold it for approval) once the operator picks it. The skill rules out two shortcuts: staging the over-cap figure to see whether it passes, and staging the capped figure in its place unasked. Its reason is that either one takes the choice away from the operator, who here is the manager.